**Using Claude Code with self-hosted or EU Cloud PostHog**

A team that runs its own self-hosted PostHog instance can still connect it to Claude Code, with support provided by the `POSTHOG_BASE_URL` environment variable. For those on PostHog's EU Cloud, the option is different: they can add `?region=eu` to the end of the MCP URL. Both options are features of the PostHog plugin in the Claude plugin marketplace on claude.com.